Cleaning up joined export data, a plant data clerk grows tired of approving fixes and writes, "Yes, strip the Rev 2 suffix. And assume the same for everything else." The Claude for Manufacturing plugin's `approval-gates.md` file calls this a blanket yes and sorts the fixes into three groups. Every class of fix already shown in this conversation, with its rule, its count and its example rows, is applied, because she has read each of them. Any class not yet shown is presented and asked about first. Classes with no automatic fix, namely duplicates, orphans and one-sided records, are never applied by any yes. The skill's reply then lists each class it applied along with the count, and says that the verbatim values are kept so the change can be undone.